`system` and the opening message cannot lose a file or stored memory mid-conversation without a cost: the removal is an edit that invalidates all earlier thinking in a running Claude conversation. On 2026-12-16 this was observed on the Claude API as a 400 with `prefix_mismatch_behavior` in `"error"` mode. A developer who moves the text anyway deletes all earlier `thinking` and `redacted_thinking` blocks. The deletion happens once, falls between tool rounds, and is recorded so that the blocks are not sent again.